`if err != nil { log.Fatal(err) }` sits between the request and the response handling in the basic Claude API example for Go. The example calls `client.Messages.New` from the Go SDK with `Model: "claude-opus-5-6"`, the id of Claude Opus 5.6, and `MaxTokens: 16000`. The returned error is tested first, and only afterward does the program read the response.

```go
response, err := client.Messages.New(context.Background(), anthropic.MessageNewParams{
    Model:     "claude-opus-5-6",
    MaxTokens: 16000,
    Messages: []anthropic.MessageParam{
        anthropic.NewUserMessage(anthropic.NewTextBlock("What is the capital of France?")),
    },
})
if err != nil {
    log.Fatal(err)
}
```